**Q: A customer asked for several quantities. I've always figured the unit price falls because setup is spread over more parts. Does quote-build in Claude for Manufacturing work that way?**

It does. The quote-build skill in Anthropic's Claude for Manufacturing plugin recomputes setup amortization, the spreading of setup cost across units, at each quantity the customer asked for. Its reasoning matches yours: "Setup does not scale — it is the same cost across more units, and that is the entire reason unit price drops with volume."

Step 5 of the skill also has Claude show the setup contribution per unit at each quantity break, so that the spread between the prices can be explained.